Before a workshop, an instructor named Daniel needs a checklist of the settings that each student must add to a forked repository so that its automation works.

LEARNINGS.md in Anthropic's archived riv2025-long-horizon-coding-agent-demo repository lists nine GitHub repository variables required for all workflows to work:

| Variable | Used by |
|---|---|
| `AWS_REGION` | all 5 workflows |
| `AGENTCORE_AGENT_ID` | `agent-builder.yml`, `stop-agent-on-close.yml` |
| `AWS_ACCOUNT_ID` | `agent-builder.yml`, `stop-agent-on-close.yml` |
| `AUTHORIZED_APPROVERS` | `issue-poller.yml` |
| `APP_CDK_STACK_NAME` | `deploy-preview.yml` |
| `SCREENSHOTS_BUCKET_NAME` | `deploy-preview.yml` |
| `PREVIEWS_BUCKET_NAME` | `deploy-preview.yml` |
| `PREVIEWS_CDN_DOMAIN` | `deploy-preview.yml` |
| `PREVIEWS_DISTRIBUTION_ID` | `deploy-preview.yml` |

The last four values come from CDK outputs, so Daniel's students copy them from their own AWS CDK deployment. Variables are added under `Settings → Variables → Actions` and read in a workflow as `${{ vars.AGENTCORE_AGENT_ID }}` and the like.